# Troubleshooting Claude Code CLI subcommands

**`claude logs` does not accept part of a session name.**
`claude logs <id|name>` prints recent output from a background session, one of the parallel sessions monitored in agent view. Partial names work from Claude Code v2.1.290 onward. On an earlier version, supply the ID, as in `claude logs 7c5dcf5d`.

**Background sessions have not picked up an updated binary.**
Run `claude respawn --all`, which restarts the running sessions. A stopped session can be restarted by ID with `claude respawn 7c5dcf5d`, because the single-session form covers both running and stopped sessions.

**An MCP login over SSH tries to open a browser.**
For a Model Context Protocol (MCP) server named `sentry`, run `claude mcp login sentry --no-browser`. Claude Code then prints the authorization URL. With an HTTP or SSE server, finish by pasting the redirect URL at the prompt.

**A `daemon` subcommand does not run.**
`claude daemon` controls the supervisor that hosts background sessions. Look at what comes before the word `daemon`, including anything a shell alias inserts. A leading `--dangerously-skip-permissions` or `--allow-dangerously-skip-permissions` still routes to `daemon`; any other flag in that position stops the subcommand from running.

```bash
claude --dangerously-skip-permissions daemon status   # runs
claude --add-dir ../lib daemon status                 # subcommand does not run
```

**`claude ultrareview` needs longer than the default.**
The non-interactive ultrareview command allows 45 minutes unless `--timeout <minutes>` sets another limit. Findings go to stdout, `--json` returns the raw payload (`claude ultrareview 1234 --json`), and the exit code is 0 for success or 1 for failure.